**Permission errors from npm install -g on Linux**

Permission errors during a global npm install of Claude Code on Linux can be solved by moving npm's prefix to a directory that the user can write to. Existing global packages are recorded first with `npm list -g --depth=0 > ~/npm-global-packages.txt`. Then the new prefix is created, put on PATH (through `~/.zshrc` for zsh) and used for the install:

```bash
mkdir -p ~/.npm-global
npm config set prefix ~/.npm-global
echo 'export PATH=~/.npm-global/bin:$PATH' >> ~/.bashrc
source ~/.bashrc
npm install -g @anthropic-ai/claude-code
```

The troubleshooting guide in Anthropic's `claude-code-monitoring-guide` repository describes this as creating a user-writable npm prefix.